`disableDesktopLocalSessions` and `sshHostAllowlist` are Claude Code managed settings keys whose effects are visible in the environment selector of Claude Desktop's **Code** tab after a restart. When `disableDesktopLocalSessions` is `true` (it requires Desktop v1.37937.0 or later) and has applied, the computer under test is grayed out or isn't listed. When `sshHostAllowlist` is the empty array `[]`, which turns SSH sessions off, the selector lists no saved connection and **Add SSH connection** is gone. These checks are for users signed in with a Claude account.